**After reconnecting to my Claude Managed Agents session in Go, some of the agent's text prints twice. What should the live loop be doing?**

It should check each event's ID against a set of IDs already seen. Here `stream` comes from `client.Beta.Sessions.Events.StreamEvents` in the Go SDK's beta API, and `seenEventIDs` is a `map[string]struct{}` filled from the session's listed history:

```go
for stream.Next() {
    event := stream.Current()
    if _, seen := seenEventIDs[event.ID]; seen {
        continue
    }
    seenEventIDs[event.ID] = struct{}{}
    switch event := event.AsAny().(type) {
    case anthropic.BetaManagedAgentsAgentMessageEvent:
        for _, block := range event.Content {
            fmt.Print(block.Text)
        }
    }
}
if err := stream.Err(); err != nil {
    panic(err)
}
```

Known IDs are skipped and new ones join the set before handling. `AsAny()` gives the concrete event type to switch on. The snippet shows only agent messages, so add your cases for stopping.